**Showing that a skill makes a difference**

A single good result does not show whether a skill did better than the agent would have done alone; that takes something to compare against. The solution is to execute each test case twice, once with the skill and once with either no skill or an earlier version of it. In Agent Skills evaluations this second run is the baseline, and the paired run is the core pattern for running evals.